**Should my tracing config check platform and model together?**

*I'm writing a startup check that decides whether Claude tracing is expected. I planned a lookup keyed on platform, API and model ID, in case, say, Microsoft Foundry only traces some models. Overkill?*

You can drop the model key. No platform with OpenTelemetry support narrows it to a subset of Claude models. Every listed API, whether the Messages API or Managed Agents, is available for all models, and that includes the Messages API on Microsoft Foundry.

Keep the platform and API keys, since those do vary. The Messages API can be traced on all seven supported platforms. Managed Agents is listed on the Claude API, Claude Platform on AWS and Claude Models on Google Cloud (Anthropic managed), with no entry for the other four.